**Comparison: four Claude clients reading one stored transcript**

A company stores Claude conversations in one database and replays them from services in different languages. One stored assistant turn fell back partway through a stream under the beta client-side refusal fallback middleware, which retries refusals on other models. Its blocks, in order:

1. a thinking block
2. a `tool_use` that was never answered
3. a `fallback` block, marking the handover
4. text from the fallback model

Saving the response unchanged was correct, because the middleware removes `fallback` blocks before a request goes out. What happens to blocks 1 and 2 depends on the client.

**Go with the middleware (also C# and Java).** Blocks 1, 2, and 3 are removed. These SDKs drop thinking blocks, `connector_text`, all `tool_use` blocks, and any `server_tool_use` lacking a result when they precede the last `fallback` block.

**TypeScript with the middleware (also Python and Ruby).** Only block 3 is removed. The service has to omit blocks 1 and 2 itself.

**PHP with `RefusalFallbackMiddleware`.** Block 3 goes, and block 2 goes too when the request streams, since PHP drops unanswered `tool_use` blocks on streaming requests only. Block 1 is the developer's job, as is block 2 on a non-streaming call.

**Any SDK without the middleware.** Block 3 is sent as stored, and the request then needs a `server-side-fallback` beta.

Turns with no `fallback` block get simpler treatment from the middleware. Their thinking blocks pass through untouched, and the API drops whichever ones the fallback model is unable to read.